Amara leads a support-tooling team. She has connected an outside server that offers Claude Code a long list of tools, and she wants one permission rule for the whole server. Writing a separate rule for every tool would be tedious.

Claude Code, Anthropic's agentic coding tool, added a way to do this in version 2.0.70: wildcard syntax for MCP tool permissions. MCP servers supply Claude Code with tools, and permission rules allow or deny their use. The pattern is:

```
mcp__server__*
```

Here `server` stands for the server in question, and the trailing `*` covers all of its tools. The syntax works in both directions. Amara can use it to allow every tool from a server she trusts, or to deny every tool from one she does not want used.